The Skills field of the Claude Console agent builder attaches skills to a Claude Managed Agents agent. Two kinds can be attached: Anthropic skills, and custom skills from the organization's library. Skills form one part of the agent definition, next to the model and system prompt, MCP servers and tools. Managed Agents and its Console builder are beta features.